**Q: I've built pipelines like this before, and I figured the orchestrator merges the workers' results so they agree. Is that what the cookbook code does?**

The code shown does not merge anything. In the Claude Cookbook orchestrator-workers tutorial (Python, December 19, 2024), the orchestrator LLM plans subtasks, worker LLMs complete them, and `process()` hands the results back side by side:

```python
return {
    "analysis": analysis,
    "worker_results": worker_results,
}
```

With no synthesis step to reconcile them, the sample outputs contradict each other. The technical and practical versions describe a bottle of 18/8 stainless steel, while the lifestyle version says it is "crafted from 100% recycled ocean-bound plastic". A synthesis phase, in which an LLM combines the worker outputs, is listed among the tutorial's suggested enhancements and is left for you to add.